The head of a marketing team has built a handy AI helper for campaign briefs and wishes colleagues could make and pass around their own, each picking whichever model suits the job. At the time of Anthropic's customer story, You.com was heading in that direction. The company planned to enhance its platform with the latest AI capabilities, focusing on customization and multi-agent systems. CTO Bryan McCann explained, "We're starting to make it multiplayer, allowing people to configure, create, and share custom agents using the model of their choice." By "multiplayer" he meant that agents could be shared among people. His words describe work that was just beginning then. Claude was one of the models You.com offered.